Two included servers, Guru and Notion, cover one connector category in Anthropic's Customer Support plugin, published in the knowledge-work-plugins GitHub repository. A support team that works in Confluence or Help Scout instead will see both of those products listed in the plugin's `CONNECTORS.md` as other options. The category that groups these four products is the knowledge base, and plugin files write it as the placeholder `~~knowledge base`, meaning the tool the user connects there.